Family licensing timelines that had taken 110 days were cut to under 90 days, a change presented as a 20% reduction. The figure is one of the headline numbers at the top of Anthropic's customer case study about Binti, the child welfare technology company that integrated Claude into the platform it provides to agencies and their social workers.